Walking through every stored file works differently once a Claude Files API integration stops sending the `files-api-2025-04-14` header. Each list response then holds only `data` and a cursor called `next_page`; `has_more`, `first_id` and `last_id` are gone. The cursor goes back in the `page` query parameter:

```http
GET /v1/files?page=<next_page value>
```

The SDK's auto-pagination helpers are an alternative, and a known set of as many as 100 files can be fetched through `ids[]`. The beta cursors `after_id` and `before_id` now produce a 400 error.